**Model preferences in MCP sampling**

Model preferences are the mechanism a Model Context Protocol (MCP) server uses to influence which LLM handles its sampling request, a request for a completion made through the client. The system combines abstract capability priorities with optional model hints. It exists because a server cannot simply request a model by name: the client may lack access to that exact model, or may prefer another provider's equivalent. Sampling is deprecated as of protocol version `2026-07-28`, and new implementations SHOULD NOT adopt it.